**Question:** Surely Claude's earlier reasoning is still useful after a summary? I planned to carry `thinking` blocks along with the turns I reinsert.

**Answer:** Filter them out. When you pause threshold compaction (beta, `compact-2026-01-12`) and put assistant turns back after the `compaction` block, remove their `thinking` and `redacted_thinking` blocks. Claude produced those blocks with the full history present. On models with preserved thinking, they fail the prefix check once a summary replaces that history, and a failed check can cause a 400 error. In Python, for an assistant `message` that you are keeping:

```python
content = [
    block
    for block in message["content"]
    if block.type not in ("thinking", "redacted_thinking")
]
```

Leave text and tool blocks unchanged, and drop the turn if the filter leaves nothing in it.